Which models should a benchmark cover? The builder of a hiking-route planner wants to compare how different Claude models narrate their trail, weather and shuttle lookups to a waiting hiker.

That narration is the progress updates beta: short notes written between tool calls, displayed through the Messages API when `thinking.display` is `"updates"` and the request carries the beta `thinking-display-updates-2026-08-18`. Nine models support it:

- Claude Fable 5.2, Claude Fable 5.1 and Claude Fable 5
- Claude Mythos 5.2 and Claude Mythos 5.1
- Claude Opus 5.6 and Claude Opus 5.5
- Claude Sonnet 5.6 and Claude Sonnet 5.5

The whole set can be tested on the Claude API, Amazon Bedrock (bedrock-runtime), Microsoft Foundry (hosted on Anthropic), or Claude Models on Google Cloud, in either its Anthropic managed or Google managed form. The other listed platforms offer fewer of the nine.